**Empty thinking blocks and restored conversations**

Filtering out thinking blocks that have no text is a known source of failures on Claude models with preserved thinking, such as Claude Opus 5.6, because empty blocks belong in the assistant turn that goes back to the API. Reconstructing a conversation from saved data is another known source. A developer debugging a Claude Platform integration that never deliberately changes `system` or `tools` should look at both practices as possible triggers of a failed prefix check.